Nadia, a founder who handles her startup's infrastructure herself, needs to put one workspace on a telemetry destination's list from her terminal. She has an API key and both IDs, and she is wondering what JSON to send.

No JSON is needed. The Claude API's Add a Telemetry Destination Workspace endpoint reads both IDs from the URL, so the curl request is an empty POST:

```bash
curl https://api.anthropic.com/v1/organizations/telemetry_destinations/$DESTINATION_ID/workspaces/$WORKSPACE_ID \
    -X POST \
    -H 'Content-Length: 0' \
    -H 'anthropic-version: 2026-10-21' \
    -H "Authorization: Bearer $ANTHROPIC_API_KEY"
```

She sets `DESTINATION_ID` to the `tdst_...` value, `WORKSPACE_ID` to the `wrkspc_...` value and `ANTHROPIC_API_KEY` to her key, which travels as a bearer token. `Content-Length: 0` declares the empty body. If the list is in `include` mode, the workspace's spans start going to the destination, and in `exclude` mode they stop.